# Design note: what is real and what is replaced in a Claude Code mod test

A mod extends Claude Code with hooks that handle events. `claude plugin test`, run from a shell, exercises those hooks outside Claude Code's normal surroundings: there is no session, nobody signs in, and the network isn't used. The mod itself is really loaded, events reach it the way Claude Code would deliver them, and the test examines what the hooks did. Problems surface at this stage instead of in a session.

**Tools are replaced.** This test targets a mod that counts tool calls and reports them through `/tally`:

```typescript
import { expect, test } from 'claude-code/testing'

test('/tally reports the tool calls the mod has seen', async ($, on) => {
  on('tool.call', () => ({ result: 'ok' }))
  await $.tool.call({ tool: 'Bash', command: 'ls' })
  await $.tool.call({ tool: 'Read', file_path: 'README.md' })
  const answer = await $.command.run({ command: 'tally', args: '' })
  expect(answer.text).toBe('Claude has made 2 tool calls since this mod loaded')
})
```

The mod's `tool.call` hook sees both events and forwards each to the stub, the hook registered with `on` that answers in Claude Code's place. Neither the `ls` command nor the file read happens. What lands in `answer` is the return object of the mod's `command.run` hook.

**Time and environment can be replaced.** The `claude-code/testing` kit exports `mock.clock(on)`, which takes over `$.clock` and hands back a mock clock. Advancing that clock from the test checks a timer without waiting for it. Likewise, `mock.env(on, { CI: 'true' })` makes `$.env.get` read from the variables you list.

**Pure logic needs no replacement.** Test files are allowed to import the mod's own files and `.ts` helpers beside them, so a plain function, such as one implementing a game's rules, can be unit tested with the kit left out.